`active_config` is a one-line file in the Anthropic configuration directory (`<config_dir>`) naming the profile that the Claude SDK should use. It ranks second: `ANTHROPIC_PROFILE` outranks it, and the literal name `default` is the last fallback. Two `ant` CLI commands write the file. `ant profile activate <name>` does so, and `ant auth login` does so when it names a profile or when the file does not exist yet.